The Admin API Guide, at `https://platform.claude.com/docs/en/manage-claude/admin-api.md`, explains how a Claude Platform organization's members, invites and keys are managed through the Admin API. It also describes how to authenticate to the Admin API and how to use it from an SDK or the CLI.